Project budgets, owners and view statuses each have a named tool (`addProjectBudget`, `addProjectOwner`, `addStatusToProjectView`), and accounts have `accountActivityFeed` and `accountManagementStatus`. Beside them sit `aggregateRecords`, `activateSequenceVersion`, `addFilesToFileLibrary`, `addDashboardTab` and `addActionActualTime`. All ten appear among the tools listed for Hive, the Claude marketplace plugin that connects Claude to a user's Hive workspace.